**Can someone walk me through a recursive Python wrapper that gives up on Claude fast mode when throttled but still survives server errors?**

This helper uses the Anthropic Python SDK:

```python
client = anthropic.Anthropic()


def create_message_with_fast_fallback(max_retries=0, max_attempts=3, **params):
    try:
        return client.with_options(max_retries=max_retries).messages.create(**params)
    except anthropic.RateLimitError:
        if params.get("speed") == "fast":
            del params["speed"]
            return create_message_with_fast_fallback(max_retries=max_retries, **params)
        raise
    except (
        anthropic.APIStatusError,
        anthropic.APIConnectionError,
    ) as error:
        if isinstance(error, anthropic.APIStatusError) and error.status_code < 500:
            raise
        if max_attempts > 1:
            return create_message_with_fast_fallback(
                max_retries=max_retries, max_attempts=max_attempts - 1, **params
            )
        raise
```

A rate limit error on a fast request deletes `speed` and calls the helper again at standard speed, which misses the prompt cache. A rate limit error on a request that wasn't fast is raised. Other status errors below 500 are raised immediately. Remaining status errors and connection errors trigger another call with one fewer attempt while `max_attempts > 1`, which replaces the SDK retries that `max_retries=0` disables.